`initialize()` and `joinSession()` report failure differently in the Zoom plugin's Video SDK Linux session-join example (anthropics/knowledge-work-plugins). The first returns a `ZoomVideoSDKErrors` value, compared with `ZoomVideoSDKErrors_Success`; on a mismatch the program calls `DestroyZoomVideoSDKObj()` and exits with 1. The second returns an `IZoomVideoSDKSession*`, and a null pointer triggers a longer teardown:

```cpp
if (!session) {
    printf("Failed to join session\n");
    video_sdk_obj->cleanup();
    DestroyZoomVideoSDKObj();
    delete delegate;
    return 1;
}
```